A game studio has just bought Claude API access through a reseller's gateway. The reseller's onboarding script was copied from its consumer trivia app, and the studio now shows up at Anthropic as a customer who uses a product.

The script creates a user profile, the record that identifies an end customer's traffic to Anthropic, but leaves out `access_type`. Without that field the value is `application`, which describes an end customer who uses your product. A company that buys API access from you needs `passthrough`, and because it isn't the default you have to send it. This is the only case in which a user profile field is required.

In the Python SDK, the gateway's create call looks like this:

```python
client = anthropic.Anthropic()

profile = client.user_profiles.create(
    access_type="passthrough",
    external_user_details={"reference_id": "studio-202"},
)
```

The trivia app's call can keep omitting `access_type`.